Linked billing is a beta feature supported by Mintlify, the Claude-powered documentation platform on the Claude Marketplace. It lets a customer link a Claude Platform organization in Mintlify, on the condition that Anthropic bills that organization directly. Once the organization is linked, Anthropic bills the customer for the Claude usage that takes place in Mintlify.